**A made-up merge queue stall used as sample data**

Anthropic's On-Call Kit, a reference implementation for putting Claude in a team's incident channel, includes an invented incident thread as test data. In that thread, dated 2026-05-16, a queue has been frozen for 25 minutes because a single pull request keeps retrying a semantic conflict in a loop. The story should not be cited as an actual outage, since the title line explicitly carries the label "FICTIONAL — test fixture". The thread is numbered INC-2014 and is stored at `test-fixtures/corpus/threads/INC-2014.md` in the GitHub repository anthropics/oncall-kit.